Owen, a technical writer, has been asked whether a developer's new Claude Code shortcut is pleasant to use. It runs without errors, but he needs criteria for judging the experience.

The testing guide in the plugin-dev plugin's command-development skill (anthropics/claude-plugins-official) offers a usability checklist for Claude Code slash commands. It sits under user experience testing and has eight items:

```markdown
- [ ] Command name is intuitive
- [ ] Description is clear in `/help`
- [ ] Arguments are well-documented
- [ ] Error messages are helpful
- [ ] Output is formatted readably
- [ ] Long-running commands show progress
- [ ] Results are actionable
- [ ] Edge cases have good UX
```

Owen can go through them in order: read the name and its `/help` description, look at how the arguments are documented, trigger an error, and examine the output. The guide counts a good user experience among the things testing should ensure, alongside correct behaviour and handling of edge cases.